**Reusing one PDF without encoding it into each call**

An application that asks Claude many questions about the same financial report can avoid sending base64 data with each Messages API request. Uploading the report and referring to it by `file_id` removes that encoding overhead, and the feature for this is the Files API. Check the platform first: `file_id` sources on Microsoft Foundry require a Hosted on Anthropic deployment, while only base64 sources work on Amazon Bedrock and on Google-managed Claude Models on Google Cloud.